An event organizer wants volunteers to sign up inside Zoom Team Chat by picking a choice from a list and typing their name, without leaving the conversation.

Two interactive card components fit, as described in the message card reference of the partner-built Zoom plugin in Anthropic's knowledge-work-plugins repository. The `dropdown` component is a select menu. Its options go in an array named `select_items`, where each option is an object with a `text` and a `value`. The `form_field` component is a text input field, written with `"editable": true` and a `text` string such as "Enter your name". Both go in the message's `body` array:

```javascript
[
  {
    "type": "dropdown",
    "select_items": [
      { "text": "Option 1", "value": "opt1" },
      { "text": "Option 2", "value": "opt2" }
    ]
  },
  { "type": "form_field", "editable": true, "text": "Enter your name" }
]
```